`connect-to-intuit-developer-platform` is a component of the Intuit Developer plugin listed in the Claude marketplace. It connects Claude Code or Codex to the Intuit Developer Platform and diagnoses platform-session access. The uses given in the plugin's listing include making the first connection, browser MCP OAuth, a login window that is missing, and a `needs-auth` state.